**Walkthrough: a Claude Enterprise group for a team whose name is not settled**

Funding for a new team arrives before anyone has agreed on its name or its first hire has started. The Admin API for Claude Enterprise (claude.ai) allows the group to exist under a working title in the meantime. The calls below use the Python SDK and an Enterprise Admin API key.

The administrator creates the group first. `POST /v1/organizations/rbac_groups` accepts a `name` between 1 and 255 characters and requires `write:rbac_groups`.

```python
import anthropic

client = anthropic.Anthropic()
group = client.beta.organization.rbac_groups.create(name="Engineering")
```

The response is an object of type `rbac_group` with an `rbac_group_`-prefixed `id`, the `name`, `created_at` and `updated_at`. Its `source_type` is `"direct"` and its `role_ids` list is empty. The group has neither roles nor members at this point.

The first hire has not joined, so the add-group-member endpoint would answer 404. The group goes on the invite through `rbac_group_ids`, to be assigned on acceptance:

```python
invite = client.organization.invites.create(
    email="newhire@example.com",
    role="managed",
    rbac_group_ids=[group.id],
)
```

This request needs `write:members` and `write:rbac_groups`. It is unavailable to organizations whose identity provider provisions users automatically through JIT or SCIM.

Once the team settles on a name, `POST /v1/organizations/rbac_groups/{rbac_group_id}` applies it, again under `write:rbac_groups`:

```python
group = client.beta.organization.rbac_groups.update(
    group.id, name="Platform Engineering"
)
```

`name` is the sole field this endpoint updates. The rename works here because the group is `direct`; on a `scim` group, which the identity provider owns, it returns 400.